A security reviewer receives three requests in one month from the same team, each asking to connect an invoice agent to another internal system. Anthropic's article "Don't let infrastructure slow down your agent build" describes this as what happens without an MCP gateway, a single authenticated endpoint in front of the MCP servers through which an agent reaches company systems. In the article's hypothetical example, an invoice agent calls three servers: Purchasing, Invoices and Supplier master. Connected directly, each is a separate integration with its own approval, credential, security review and audit log, which can slow processes down as agents scale. There is also no single place to control which data the agent can reach. Moving from historical data in evals to live data in production then means reconfiguring every connection separately.